"Give me the short version of how to roll this out," says the CTO of a catering-quote platform, whose agents are about to get daily reviews of their sessions. The developer is enabling risk detection on a self-hosted Claude Managed Agents server, and three best practices cover the request.

1. **Set up email.** The team is then notified when a daily check finds high-risk sessions or pauses an agent.
2. **Turn it on for all agents.** Agents created afterward get reviewed automatically.
3. **Read findings before turning on automatic pause.** Automatic pause lets the server halt an agent with several high-risk sessions, and a pause stops that agent's running sessions.

The third point matters for a quoting agent that is halfway through a banquet order. The team should first see what risk detection flags for its own agents.